Allowing uncertainty is a technique for minimizing hallucinations in the outputs of applications built on Claude Platform. A hallucination is content that a model presents as fact without real support. With this technique, the developer lets Claude say that it is unsure. It stands beside two other techniques with the same aim: grounding responses in direct quotes and verifying claims with citations.